A continue request (`"thread": {"type": "continue", ...}`) extends a message thread, the server-held Claude conversation offered in beta on the Messages API under the header `message-threads-2026-08-12`. When such a request is streamed and the stream drops before the `message_stop` event, recovery has two steps. First, resend the identical continue request. Second, check for an error: `thread_already_continued` or `thread_continue_in_flight` on that retry means you should replay, which is sending the full conversation from your own copy in a new request with `"thread": {"type": "create"}`.